**My task shows as finished. Does `tasks/get` include the output, or do I need something else?**

You need a different method. SEP-1686, the Model Context Protocol tasks proposal created 2025-10-20, uses `tasks/get` for state and `tasks/result` for the result of a completed task. Send `tasks/result` with the `taskId` in `params`. In the proposal's example, the `result` holds a `content` array with one text item, plus `"isError": false`:

```json
{
  "content": [
    {
      "type": "text",
      "text": "Current weather in New York:\nTemperature: 72°F\nConditions: Partly cloudy"
    }
  ],
  "isError": false,
  "_meta": {
    "modelcontextprotocol.io/related-task": {
      "taskId": "786512e2-9e0d-44bd-8f29-789f320fe840"
    }
  }
}
```

This reflects the experimental feature in the `2025-11-25` specification, not later revisions.